**A finished call whose results never clear**

A developer using context editing (beta) on the Claude API may notice that one tool call and its results persist in the prompt long after the call completed, still taking up tokens. The same call also has no effect on the `keep` count or on a `trigger` in `tool_uses`. This is expected when the call was an async tool call that the application answered with `status: "running"`. The `clear_tool_uses_20250919` strategy never clears such calls or their results.